**Runbook: from the claude.ai settings page to a first authenticated request**

This procedure is for the primary owner or an organization owner of a Claude Enterprise organization who is issuing an Enterprise Admin API key, the credential that programs use to manage the organization. Have the full list of scopes ready.

**Issue the key**

1. Sign in to claude.ai, open **Organization settings**, and choose **API**. The direct address is https://claude.ai/admin-settings/api-access.
2. Find the **Keys** section and click **Create key**.
3. Enter a name and select the scopes.
4. Click **Create**. One scope triggers an extra click: when `delete:compliance_user_data` is among the selections, finish with **Confirm and create key**.

**Save the secret**

The value on screen begins with `sk-ant-api01-`. Copy it into your secrets manager straight away, because claude.ai displays the complete secret a single time.

**Attach it to requests**

Either of two headers carries an Admin API key. The first form is also the way to send an access token with the `org:admin` scope:

```http
Authorization: Bearer <credential>
```

The second form is available for keys:

```http
x-api-key: <key>
```

**Read the result**

A response of `403 Forbidden` is what an endpoint returns when the key is missing a scope that the endpoint requires. Read the error message before changing anything, since it lists the scopes that the endpoint accepts. Compare that list with the scopes selected in step 3.